`googlecloud.NewClient()` in the Anthropic Go SDK and `GoogleCloudBackend` in the Anthropic Java SDK are what code uses for Claude Models on Google Cloud (Anthropic managed), the offering where Anthropic operates the Claude API. Their counterparts, `vertex.WithGoogleAuth()` and `VertexBackend`, are for Claude Models on Google Cloud (Google managed), the offering that Google operates within Agent Platform.

| Language | Anthropic managed | Google managed |
| --- | --- | --- |
| Go | `googlecloud.NewClient()` | `vertex.WithGoogleAuth()` |
| Java | `GoogleCloudBackend` | `VertexBackend` |